Drone photos of vine rows are piling up at a vineyard-mapping startup, which runs its agent on Kubernetes. The Azure storage is ready, and the developer is unsure which file to edit and whether the server needs more resources.

For self-hosted Claude Managed Agents, one place covers both. The Files API, in preview, needs a named file store and 1 GiB more memory, and both go in the `server` block of the server values file:

```yaml
server:
  resources:
    requests: {memory: 2560Mi}
    limits: {memory: 7Gi}
  config:
    files:
      store:
        backend: azure
        azure: {account: acmecmafiles, container: files}
```

The figures `2560Mi` and `7Gi` are the chart's default memory plus that 1 GiB, so a deployment that already uses other values adds 1 GiB to its own numbers. The startup swaps in its own `account` and `container`, then applies the change.